# Trace: One Prompt's Path Through the Message Batches API in Rust

Follow the prompt "Summarize Macbeth" as the Anthropic Rust SDK carries it through a Message Batch, the Claude API's way of submitting several requests at once and collecting results afterward.

**It becomes parameters.** The text is turned into a user message and combined with a model and a token limit. The type is `BatchCreateRequestParams`; batched requests do not take `MessageCreateParams`.

```rust
let params = BatchCreateRequestParams::builder()
    .model("claude-opus-5-6")
    .messages([MessageParam::user("Summarize Macbeth")])
    .max_tokens(16000)
    .build();
```

**It gets a label.** `BatchCreateRequest` pairs those parameters with an identifier of the caller's choosing.

```rust
let request = BatchCreateRequest::builder().custom_id("request-2").params(params).build();
```

**It is submitted and waited for.** With the request placed among others in `requests`, and `let batches = client.messages().batches();` defined, the program calls `batches.create(requests).await?`, then polls `batches.retrieve(&batch.id).await?` until the batch has ended.

**It is found again.** The last of the four steps (build, submit, poll, read) is `batches.results(&batch.id).await?`. Our prompt may have been second going in, but it can come out at any position, because result order is not guaranteed. The program recognizes it by reading `request-2` from `line.custom_id`.

**Its ending is inspected.** Success is checked in two layers, in this arm of a `match` on `line.result`:

```rust
MessageBatchResult::Succeeded(result) => match &result.message.stop_reason {
    Some(StopReason::EndTurn) => println!("[{id}] {}", result.message.text()),
    other => eprintln!("[{id}] Stopped: {other:?}"),
},
```

Here `id` is the value taken from `line.custom_id`. The summary is printed only when the message stopped with `EndTurn`. Had it been refused or cut off, the second arm would log the stop reason instead.